An outdated dependency is the cause when a Claude API call in PHP throws `Unknown named parameter $model`. The Anthropic PHP SDK took one `$params` array through v0.4.0, so passing `model:` by name fails on those releases. To keep the named-argument code, move the SDK to v0.5.0 or newer. The Composer command that performs the upgrade is `composer require "anthropic-ai/sdk"`.